**Three AWS routes to Claude, and what each lists for fallback credit**

A developer reaching Claude through AWS may be on Amazon Bedrock, Amazon Bedrock (bedrock-runtime) or Claude Platform on AWS. All three offer fallback credit through the Messages API. With this feature, a refusal hands back a token, and a retry on another model redeems it to avoid paying to cache the conversation twice.

Since the feature is in beta, requests need a beta header. Such headers are how Claude Platform opens experimental features and new model capabilities ahead of their arrival in the standard API. The valid values depend on the route.

The two Bedrock routes behave as a pair. Each lists `fallback-credit-2026-07-01` or `fallback-credit-2026-06-01`, and on Amazon Bedrock the token is tied to the caller identity because workspaces do not exist there.

Claude Platform on AWS sides with the Claude API instead. It lists those two values plus `server-side-fallback-2026-07-01` and `server-side-fallback-2026-06-01`.

The asymmetry matters when code moves between routes. Going from Bedrock to Claude Platform on AWS, the header remains a listed choice, since both Bedrock values are among the four. Going the other way can be a problem: an integration that turns on fallback credit with a `server-side-fallback-*` value cannot count on it on either Bedrock route. The same limit applies outside AWS to Claude Models on Google Cloud (Google managed). Such an integration should change to one of the `fallback-credit-*` values as part of the move.